**A plugin's server won't connect, though managed servers do**

Lena, a marketing operations lead, adds a plugin to Claude Desktop on 3P (third-party). The plugin bundles a remote MCP server, and that server never connects, even though the remote MCP servers her IT team manages respond normally.

The two connections come from different parts of the product. Remote managed MCP servers are part of the app's traffic, meaning the Claude Desktop window. A server bundled by a marketplace plugin or a user-added plugin is reached by the agent, which is the Claude Code engine that the app runs for every session in the Claude and Code tabs.

The agent sends inference requests and makes its own remote MCP connections. In Code sessions, it also makes its own web fetches and plugin installs. Because the app and the agent do not resolve the proxy the same way, Lena's IT team should look at the agent's proxy.